**Smallest params struct for a smoke test against Claude Opus**

*I'd like a throwaway streaming call in Go to confirm my setup works. What goes in the request, and must I hunt down a constant for the model name?*

A plain string does the job for `Model`. This minimal request for the Claude API Go SDK sets three fields: the model, `MaxTokens`, and one user message.

```go
params := anthropic.MessageNewParams{
    Model:     "claude-opus-5-6",
    MaxTokens: 64000,
    Messages: []anthropic.MessageParam{
        anthropic.NewUserMessage(anthropic.NewTextBlock("Write a haiku")),
    },
}
stream := client.Messages.NewStreaming(context.Background(), params)
defer stream.Close()
```

`anthropic.NewTextBlock` wraps the prompt, `anthropic.NewUserMessage` makes it a user message, and `Messages` is a slice of `anthropic.MessageParam`. Loop with `stream.Next()` to read events, then check `stream.Err()`.